A nursing student has forty pages of typed lecture notes on the cardiovascular system and wants them in a question-and-answer format she can drill, without copying each term onto a card by hand. She already works in Claude and would like to stay there.

Quizlet, a plugin listed in the Claude marketplace under the tagline "Flashcards, instantly", fits this need. It takes a prompt, a file or a set of notes and produces flashcards from it directly inside Claude. Her notes count as valid input, and so would a plain request about a subject if she had no notes at all.

To use it, she adds the plugin from its marketplace page with the "Add to Claude" button, then asks for a flashcard set on her topic. According to the listing, Quizlet handles the rest from there.